The Claude Cookbook's security review recipe is the starting point for an offline reviewer of Claude Managed Agents (beta) sessions. An offline reviewer is an optional job, separate from the reviewed sessions, in which Claude reads session events and flags behavior beyond what the agent was granted. The recipe contains three things: a review prompt, setup steps, and working code.

```text
https://platform.claude.com/cookbook/managed-agents-cma-agent-security-review
```